A materials chemist asks Claude about a coating technique and wonders whether the answer reflects recently published work or only what the model learned in training. She wants answers drawn from the current literature.

With Scholar Gateway (Beta), the Wiley connector for Claude, the answer no longer rests on general AI knowledge alone. Scholar Gateway searches current literature from Wiley journals and research databases and delivers evidence-backed answers with complete source metadata. She should keep one limit in mind: the Beta provides access to Wiley content only. A paper that her colleague published with another publisher falls outside what it searches for now, although additional publisher sources have been announced as coming. She connects it under Settings > Connectors in Claude by clicking "Connect" and authenticating with her Wiley account.